Render order is the sequence in which the Claude API lays out the parts of a request as one prompt: `tools` comes first, `system` second and `messages` last. Prompt caching matches against this rendered form. Since the match is on a prefix, an edit to `tools` invalidates cached `system` and `messages` content behind it, and an edit to `system` invalidates the cached conversation that follows.